Questions about current events can lead Claude to a confused answer. The cause is a possible gap in training: in certain subject areas, the latest information might not have been part of what Claude learned from. When that gap leads Claude to give an incorrect or misleading response, it is a case of hallucination, the name for such errors in frontier Generative AI models like Claude.